A bond investor is reviewing a structured credit deal before a committee meeting. She needs to know whether Claude can be connected to information about the transaction as a whole, and she wants the exact tool names to pass to a colleague who approves new software.

The Morningstar Credit Analytics connector for Claude, listed in the Claude marketplace on claude.com, includes ten deal-level tools:

- DealSearch
- DealDetail
- DealLoans
- DealBonds
- DealTopLoansSummary
- DealLossForecast
- DealCommentary
- DealNoteworthyMetrics
- DealBreakdowns
- DealSurveillanceDashboardUi

All ten names begin with "Deal," which sets them apart from the connector's loan, newsflash, explorer and portfolio tools. Morningstar describes the connector as MCP-powered and as bringing its investment data and independent research into AI workflows. The investor's colleague can match these names against the listing page, where the "Add to Claude" button also appears.